The semantic layer in Anthropic's analytics stack holds the compiled metric and dimension definitions. If a question maps cleanly to a defined metric, the analytics agent calls a function and gets one number, the same number every other surface in the company produces. According to the data team's June 3, 2026 article on self-service analytics with Claude, Anthropic's internal agents are structurally required to use the semantic layer first. That requirement comes from skill instruction, a skill being a folder of markdown the agent reads on demand.